**Reviewing a colleague's Claude Managed Agents config, and the GitHub MCP entry has a URL but no credential at all. Is that a bug?**

It's correct as written. In the Managed Agents beta, the agent definition declares the GitHub MCP server by URL, `https://api.githubcopilot.com/mcp/`, and holds no authentication token. The GitHub token used to clone the repository and push to it arrives later, when a session is created. It goes in the `authorization_token` field of the `github_repository` resource, the entry that mounts the repository into the session sandbox:

```python
resources=[
    {
        "type": "github_repository",
        "url": "https://github.com/org/repo",
        "authorization_token": "ghp_your_github_token",
    },
]
```

Check the Python session-creation code for that field instead. You won't find the value by inspecting API responses, since the token is not echoed back.